Checking forty wind turbines takes a maintenance planner's assistant forty trips through the model, one per turbine. The engineer would rather have a single loop do the lookups and report only the faulty units.

Programmatic tool calling on the Claude API does this: Claude writes code that calls the tool inside a sandboxed container. The first request needs three ingredients: the `code_execution` tool (version `code_execution_20260120` or later) in `tools`, `allowed_callers` on each tool meant to be called from code, and the user message. With the Python SDK:

```python
client = anthropic.Anthropic()

response = client.messages.create(
    model="claude-opus-5-6",
    max_tokens=4096,
    messages=[{"role": "user", "content": "Which turbines report faults?"}],
    tools=[
        {"type": "code_execution_20260120", "name": "code_execution"},
        {
            "name": "get_turbine_status",
            "description": "Returns one turbine's status as a JSON object.",
            "input_schema": {
                "type": "object",
                "properties": {"turbine_id": {"type": "string"}},
                "required": ["turbine_id"],
            },
            "allowed_callers": ["code_execution_20260120"],
        },
    ],
)
```

The model must support the feature. Claude Haiku 4.5 accepts this tool version but does not support programmatic calling.